**Undelivered messages between Claude Code sessions**

Two kinds of failed delivery between Claude Code sessions used to go unreported to the sender. Messages dropped by a recipient's inbox, because of a full queue or a rate limit, disappeared silently, and a send to a session on the same machine that declined inbound messages looked successful. Version 2.1.238, released August 20, 2026, changed both: the dropping session notifies the sending one, and a declined send comes back as "refused". An example of a configuration that declines messages is `crossSessionInbound: "refuse"`.